**Troubleshooting: 400 error on a Managed Agents memory store request**

**Symptom.** A call to a Claude Managed Agents memory store endpoint (beta), such as creating a store, returns a `400` error. A memory store is the collection of text documents that lets an agent keep information across sessions. Your code sets beta headers explicitly.

**Likely cause.** The request carries both `managed-agents-2026-04-01` and `agent-memory-2026-07-22`. That pair is rejected on memory store calls on the Claude API, Claude Platform on AWS, and Claude Models on Google Cloud (Anthropic managed).

**Fix.** Swap the header; do not stack it. On memory store calls, replace `managed-agents-2026-04-01` with `agent-memory-2026-07-22`.

**Do not over-apply the fix.** Session endpoints still use `managed-agents-2026-04-01`. Attaching a memory store to a session counts as a session call, so it uses that header as well.

| Request | Beta header |
|---|---|
| Memory store call (not Amazon Bedrock) | `agent-memory-2026-07-22` |
| Session call, including attaching a store | `managed-agents-2026-04-01` |
| Memory store call on Amazon Bedrock | `managed-agents-2026-04-01` |

**Amazon Bedrock differs.** There, memory store requests use `managed-agents-2026-04-01`, and `agent-memory-2026-07-22` should not be sent. The agent on Bedrock also reaches a store through memory tools run by the service, not a mounted sandbox directory. AWS's documentation covers the setup.

**Will changing headers alter my listings?** No. `GET /v1/memory_stores/{memory_store_id}/memories` behaves identically under either header. Results arrive in a stable order defined by the server, and `path_prefix` and `depth` apply the same way.